An integration test for Claude prompt caching sends one request twice, unchanged, and asserts that the second response read tokens from the cache. In Python, with `response` holding the result of the second identical Claude API request:

```python
assert response.usage.cache_read_input_tokens > 0
```

`cache_read_input_tokens` counts tokens served from the prompt cache. Because the test keeps running, it catches a later edit that breaks caching without an error. Monitoring the `usage` fields is an alternative guard, and both are preferable to a one-time manual inspection.